**Q: Claude in Chrome: is that only for certain higher plans? I pay for Claude and want it to read my analytics dashboards.**

If you're on a paid plan, you can use it. Claude in Chrome is a browser extension that is available to all paid plan users. To pull metrics with it, install the extension, log into your analytics tools such as Amplitude or Mixpanel in Chrome, and describe the metrics you need. Claude then navigates the dashboards and compiles a summary that is ready to paste into your team update.